**Quick commands that fail on a code-protected server**

Noor, a backend developer, connects Claude Desktop to a server that asks for a code from her authenticator. When she types `!git status` into the session, the command fails, and opening a terminal tab prompts her for another code.

Her server combines two settings: `sshd_config` has `MaxSessions 1`, allowing one session per connection, and the login requires a one-time code. In a Claude Desktop SSH remote session, where Claude Code runs on the remote host, users on such a host get a prompt at each sign-in for a connection or a terminal tab. Commands that start with `!` fail on that host.

Noor should open a terminal tab, enter a code at its prompt, and run `git status` and her other commands there.